# Reference card: limits on `browser_state`

`browser_state` is the content block through which an application reports open tabs to the Claude API's browser use tool (`browser_toolset_20260801`). The API enforces the following limits on it.

| Item | Limit |
| --- | --- |
| Entries in `tabs` | 100 at most |
| Entries in `state_changes` | 200 at most |
| Length of each `tab_id`, `title`, `url` | 4,096 characters at most |
| Characters barred from those three fields | Control characters (newlines included), Unicode line separators, Unicode paragraph separators |
| Empty value | Not allowed for `tab_id` |

**Where identifiers come from.** The application invents them. Any stable string inside the limits works, and a simple counter or the page identifier from an automation library are both typical choices. One further rule concerns history: as long as an earlier result lists a tab as open, its `tab_id` can't be given to another tab.

**Inbound values are covered too.** After a successful `switch_tab`, Claude reads `Switched to tab {tab_id}`, and after `close_tab` it reads `Closed tab {tab_id}`. The API fills that placeholder from the call's own `input.tab_id`, which is why the `tab_id` rows above also bind what Claude passes. A value containing a newline, for instance, gets an error result and no block:

```json
{
  "type": "tool_result",
  "tool_use_id": "toolu_01WvHSbQVV9j5nWGvTmk4vNL",
  "toolset_name": "browser",
  "is_error": true,
  "content": [{ "type": "text", "text": "tab_id contains a control character" }]
}
```

**What the limits don't do.** Titles and URLs originate with the page and end up in text Claude reads, which makes them a route for prompt injection. A hostile title can fit comfortably within 4,096 ordinary characters. The limits are a floor, so the application sanitizes page-supplied URLs and weighs truncating or dropping titles that look suspicious.